`Message` is the Java class that `client.messages().create(...)` returns in the Anthropic Java SDK, and `MessageCreateParams` is the class it takes. The pair follows the SDK's general rule for the Claude API: build an instance of a `Params` class, pass it to the client method that corresponds to it, and receive the response deserialized into a Java object.

```java
import com.anthropic.models.messages.Message;
import com.anthropic.models.messages.MessageCreateParams;
import com.anthropic.models.messages.Model;

MessageCreateParams params = MessageCreateParams.builder()
    .maxTokens(1024L)
    .addUserMessage("Hello, Claude")
    .model(Model.CLAUDE_OPUS_5_6)
    .build();

Message message = client.messages().create(params);
```